**`ship-local` in Claude Code settings**

`ship-local` is the name that Claude Code's built-in `/ship` command has in settings. Setting it to `"off"` under `skillOverrides` in a settings file turns off only the built-in `/ship`, which lets a custom skill or command called `/ship` keep its name. Restart Claude Code after the change. The setting requires Claude Code v2.1.333 or later.

```json
{
  "skillOverrides": {
    "ship-local": "off"
  }
}
```